**Where do I look when a sandbox pod won't come up?**

*Hi all, my self-hosted Claude Managed Agents sandboxes on Kubernetes aren't starting, and I suspect networking. Which log tells me, and what usually causes it?*

Read the logs of the sandbox's `worker` container. A failed startup check, meaning the pod connected to an address that should be blocked, logs `refusing to start: this pod can still reach`, followed by the address.

Use that address to narrow things down. One common cause is a network plugin that isn't enforcing policies for the address's IP version. It must enforce them, IPv6 included, so note whether the logged address is IPv4 or IPv6. Another common cause is a network policy or host firewall rule of your own that opens the address. Fix that by excluding sandboxes from the rule.